The paging policy in the ONCALL.md template of Anthropic's On-Call Kit says deterministic alerts always page humans directly and that Claude is never in the detection path. Its paging criteria have two purposes. They are the values Claude uses when proposing deterministic rules, which covers starter rules for new services and tuning proposals after incidents. They also define page-severity for Claude's own findings during triage, such as a correlation discovery or an unalerted symptom. Every page/no-page decision is logged per rule 3a of the kit's CLAUDE.md.